Why does checkout feel slow at a bike rental company whose booking flow asks Claude to suggest routes? The .NET developer has wrapped each call in a homemade stopwatch, while the rest of the application already reports through OpenTelemetry. The Anthropic C# SDK can join that setup. It emits a span, OpenTelemetry's record of one operation, for every request that it sends. The condition is that the application registers the SDK's sources with its OpenTelemetry tracer provider, by including this call in the provider's configuration:

```csharp
AddSource("com.anthropic.sdk.csharp*")
```

Keep the trailing asterisk in the string. With the sources added, each Claude API request the booking flow makes through the SDK yields a span, which can be sent on to the team's observability platform.